`velocity_uncertainty` is the AnnData layer in which the veloVI reference of the scvi-tools skill, part of Anthropic's bio-research plugin, saves `velocity_std`. That value is the uncertainty that the veloVI RNA velocity model returns from `vae.get_velocity`. The reference then averages it per cell with `.mean(axis=1)`, writes the result to the `obs` column `mean_velocity_uncertainty`, and colors a UMAP plot by that column using Scanpy, imported as `sc`.

```python
adata.layers["velocity_uncertainty"] = velocity_std

adata.obs["mean_velocity_uncertainty"] = velocity_std.mean(axis=1)
sc.pl.umap(adata, color="mean_velocity_uncertainty")
```